**Auditing question: if I count the sessions my cron agent created, is that the same as counting how often it triggered?**

No. A trigger can be rejected before any session exists, and a session count misses those attempts. Claude Managed Agents (beta header `managed-agents-2026-04-01`) writes a deployment run record, with an ID that starts with `drun_`, for every trigger attempt of a scheduled deployment, successful or not. Audit those records, which are independent of the session lifecycle. In the Python SDK:

```python
for run in client.beta.deployment_runs.list(deployment_id=deployment.id):
    print(run.created_at, run.session_id or run.error.type)
```

Each printed line is one attempt: the session ID when a session was created, or the error type when creation was rejected.